While writing the runbook for a meal-planning app that calls the Claude Messages API, a backend developer reaches a blank she can't fill: if a person at Anthropic ever opened one of the app's stored prompts, where would her team see it?

Access Transparency answers that question for eligible customers. It creates an audit record of human access to an organization's data by Anthropic personnel. Once it is enabled, every human view of the organization's retained covered content by an Anthropic employee writes an `anthropic_access` activity to the organization's Compliance API Activity Feed. Covered content means prompts and responses sent through the Claude Messages API or Claude Code sessions, limited to features that zero data retention (ZDR) covers and to platforms listed as covered.

Her runbook entry becomes one instruction: read the Activity Feed through the Compliance API and look for `anthropic_access` activities.